**New to this. The MCP tunnel forwards to `http://localhost:8080`, not https, so where do my certificates get used?**

They are used one layer further in. For MCP tunnels on Claude Platform (research preview), the proxy listens on `:8080` over plain WebSocket. A TLS handshake, called inner TLS, then takes place inside that WebSocket stream using your server certificate. Anthropic verifies this inner handshake against the CA (certificate authority) registered in the Claude Console.

The server certificate has one naming rule to remember: its Subject Alternative Name (SAN) must include `*.<tunnel-domain>`. For a tunnel whose domain is `abcd1234.tunnel.anthropic.com`, the SAN has to list `*.abcd1234.tunnel.anthropic.com`. The manual install's reference commands list the bare domain as well.